Choosing where to run Claude is still an open question for a startup building a ballroom-dance lesson scheduler. One requirement is settled: request traces must reach the team's monitoring service, using a feature that has stable status.

Claude Platform's OpenTelemetry export meets that on three platforms. Its status is stable on the Claude API, on Claude Platform on AWS, and on Claude Models on Google Cloud (Anthropic managed). On each, the team adds a destination, which tells the API the observability platform's OTLP endpoint and how to authenticate with it.

Getting access to set one up differs by platform. In a Claude Console organization, the admin role adds destinations. On Claude Platform on AWS, the sign-in to the Console goes through the AWS Console. On Claude Models on Google Cloud (Anthropic managed), the IAM role `roles/claude.admin` is what opens the Console and allows adding destinations.